**`validate_prompts` and `validate_tool_calls`**

Both booleans belong to the `inference_hooks_configuration` setting returned by the Compliance API at GET `/v1/compliance/organizations/{organization_id}/settings`. `validate_prompts` reports whether Inference hooks inspect prompts while the `enabled` field, which says whether the organization's endpoint is asked for verdicts, is true. `validate_tool_calls` reports whether the tool calls of an inspected request must also wait for a verdict before running. The second depends on the first: `validate_tool_calls` is false whenever `validate_prompts` is false.

An excerpt where prompts are inspected but tool calls do not wait:

```json
{
  "enabled": true,
  "validate_prompts": true,
  "validate_tool_calls": false
}
```